The close-month skill of Anthropic's Small Business plugin accepts tools that it doesn't name, once they have been connected through `build-connector`. After the connection exists, the new tool joins the skill like any other optional connector. The same approval gates apply to it, meaning the points where Claude waits for the owner, such as sign-off on the close or approval before the packet goes to an accountant.